**The get-bucket request in a storage event handler**

`GET /v1/organizations/external_storage/{external_storage_id}` is what a handler calls after it returns `2xx` for `external_storage.failed` or `external_storage.recovered`, events of Claude API organization webhooks (beta). The ID is the event's `data.id`. Authenticate with an Admin API key or an `org:admin` token, and send the beta header:

```http
GET /v1/organizations/external_storage/estrg_01SDCCSbTxrXDpWc1phhtcfK
anthropic-beta: efs-2026-10-01
```

The call runs no live test of the customer-owned storage bucket. `status.healthy` says whether it passed the latest check that reached a result, and `status.last_checked_at` gives the time of that check.